**Q: What goes at the very top of a math lesson plan built with the `k12-lesson-plan-creation` skill?**

The plan opens with "At a glance". In this skill from Anthropic's k12-teacher-skills repository, that opening quotes the standard verbatim in a `special` callout. It is the one verbatim quote of the standard, and everywhere else standards go by code plus a short gist. Next comes a one-line lesson arc that names the phases with their minutes, for example "Launch 8 → Explore 15 → Discuss 12 → Synthesize 5 → Exit 5", so that the period's shape is visible before any detail. Materials are named plainly, item by item, as in "Number cards 0-20". The SMPs (Standards for Mathematical Practice) are named there as well.